**Only some of our plugins ever hit `registration_pending` on upload. What separates them from the rest?**

The pin is the condition to look at. In the Plugins API, only an upload to a plugin that is not pinned can return `registration_pending`. A plugin is pinned once `served_version_id` has been set to choose the version that members get.

The error arrives as a `503` with `error_code: "registration_pending"`. It means the files were stored, but the server did not finish registering the new version's skills with claude.ai. Registration is the step that makes those skills usable by members, so the version exists while that step remains incomplete.